A fitness studio streams classes through Zoom meetings embedded in its members' site. The developer is adding a diagnostics panel and wants two answers about each member's browser: does it have the real-time connection technology used for video, and can it keep the screen from going dark during a long class?

The browser-support reference in the Zoom plugin for Claude shows both checks for the Zoom Meeting SDK for Web. WebRTC support is detected by looking for `RTCPeerConnection` under its standard name or its `webkit` and `moz` prefixed names. WakeLock, the browser API behind the SDK's Stay Awake feature, is detected on `navigator`:

```javascript
// Check WebRTC support
const hasWebRTC = !!(window.RTCPeerConnection || 
                     window.webkitRTCPeerConnection || 
                     window.mozRTCPeerConnection);

// Check WakeLock support (Stay Awake)
const hasWakeLock = 'wakeLock' in navigator;
```

The reference lists Stay Awake as unavailable on Firefox and on iOS and Android.